Suggesting code that a developer must then run separately is different from finishing an analytical task end-to-end. Anthropic said on May 22, 2025 that Claude can do the latter in one interaction: loading a dataset, producing exploratory charts, spotting patterns and refining the output after seeing the execution results. This relies on the code execution tool, a beta feature of the Anthropic API that runs Python in a sandbox and was presented together with Claude Opus 4 and Sonnet 4.